**Why a late tool result uses more input tokens than its output**

A tool output with many lines costs extra input tokens when it reaches Claude as a late result, meaning a `tool_result` sent for an earlier call that was first answered as still running. Each output line brings one or two additional tokens. The cause is the short text that the Claude API adds to the results of async tool calls. Running results, the first answers marked `status: "running"`, receive added text too, and it is also counted as input. Generating or reading this text is never the application's job.